**Which format does incremental output from Claude use?**

Incremental output from the Claude Messages API comes as server-sent events, abbreviated SSE. In the sample below, the `event:` line gives the named event type and the `data:` line holds the associated JSON:

```sse
event: content_block_stop
data: {"type": "content_block_stop", "index": 0}
```

A response is made up of many such events, delivered one after another. To receive it in this form, set `"stream": true` when you create the Message.